The trust-domain wildcard `spiffe://prod.example.com/*` is the widest `subject_prefix` for that domain in an Anthropic Workload Identity Federation rule, which decides who can exchange a token for Claude API access. It admits all workloads in the SPIFFE trust domain. The risk grows when the rule has no `audience` matcher: JWT-SVIDs (SPIFFE's signed workload tokens) issued for any audience are then accepted, including those a workload requested for an unrelated relying party. This `match` block has both problems:

```json
"match": {
  "subject_prefix": "spiffe://prod.example.com/*"
}
```